**Q: We enabled HIPAA in Claude but only for chat. Our developers assume Claude Code in the terminal is covered too. Are they right?**

Only if your organization has zero data retention (ZDR) for Claude Code. An organization that has enabled HIPAA has one of three configurations: chat only, Claude Code and Cowork (local mode), or unified.

Under chat only, your Business Associate Agreement (BAA) with Anthropic covers chat. Claude Code (local mode), which means the terminal and the Code tab of Claude Desktop, isn't covered without ZDR for Claude Code. Cowork (local mode), Claude Code cloud sessions, scheduled tasks in the cloud, Remote Control, and Cowork in the cloud aren't covered either. Unified Claude, the experience combining chat and Cowork, isn't available in this configuration.